A retention period that's too short doesn't cancel deletion in self-hosted Claude Managed Agents. Picture a server that offers risk detection, the review of sessions for risky acts, only by default, because nobody set `risk_detection.serve`. An operator enters an age below `672h`. The server substitutes `672h` for that entry and goes on deleting reviews and past checks, which can't be recovered. Had the operator written `serve: true` explicitly, the same entry would have stopped the server from starting. The setting governed by this rule is `risk_detection.retention_age`.